**What does /start do in Claude Cowork?**

`/start` is a skill in the Productivity plugin for Claude Cowork. When you run it, it walks next week's calendar and writes a brief for each meeting, combining the context for that meeting with an agenda. It is the skill to reach for when you want to see the coming week's meetings prepared in one pass instead of assembling background one event at a time. It comes with the Productivity plugin, so add that plugin to get it. Where an admin manages plugins and Productivity isn't available yet, a plain week-ahead prompt to Claude works without it.